Three tickets reach a help desk technician in one morning, all with the same complaint. Colleagues in another agency have Claude building presentations and posters for them, and these employees can't find any way to do that in their own app.

The employees are describing Design and Slides in Claude Desktop for Claude for Government, which let a person ask Claude for a design or a slide deck. The technician has two conditions to check. First, the app must be Claude Desktop 6.6395.0 or later. Second, Design and Slides are off until administrators turn them on, so an up-to-date app isn't enough. A tenant administrator or organization owner turns them on in the admin portal, and people see the card and command only for each one that was turned on. The technician should also tell the employees that Design and Slides are in beta.